**Glossary: five latency terms for prompt caching on the Claude API**

**Time to first token (TTFT).** The wait between sending a Claude API request and receiving the first piece of the reply. Every input token that is not cached adds to it, on every call that sends that token.

**Cache read.** What happens when a request begins with a prefix (an opening stretch of the prompt) that prompt caching has already stored. Developers place the cache with `cache_control` markers. Because a cached prefix is not processed a second time, TTFT falls on each call that reads it, and the gain grows with the amount of the prompt that is cached.

**Pre-warming.** Filling the cache ahead of a real request, so that the first call after a quiet spell finds it ready. A longer cache duration (TTL) and keep-alive requests address the same gap. All three are billed, so write the cost next to the seconds saved. Pre-warming is justified only when a user actually sits through that first wait.

**Cache Diagnostics.** The feature that shows what changed when cache reads fall and no cause is visible. The first check on whether caching works is the usage data on responses. Reading the code does not confirm that any request hit the cache.

**Message thread.** A way to stop re-sending a conversation. Caching spares the model from re-reading the prefix, yet each call still uploads the entire conversation, and the API handles all of it again before the model starts. With a thread, every call after the conversation's first carries only its new messages.